**How to Run a MAIA Project Through Claude**

MAIA is a geospatial research engine for questions about places in the United States, and its connector for Claude lets a user direct MAIA's work. The steps below cover what the connector supports.

1. **Start a project for a county.** Ask your question in plain language. MAIA's agent does the research and builds the answer as a project, meaning a map together with a table.
2. **Take part during the run.** MAIA may have questions, and you can answer them through the connector. Larger steps can be approved there as well.
3. **Check progress.** The connector lets you see how the work is coming along.
4. **Send follow-up requests.** Further requests go to MAIA through the same connector.
5. **Review the results.** You can look over the layers and views of your projects. For the complete result, follow the link that comes with each answer, which leads to the full map and table in MAIA.
6. **Save what should carry forward.** The connector lets you store notes and reusable skills, and MAIA uses them in later projects. Its tools include `save_to_maia_memory`, `save_skill` and `list_skills`.